Two keys from the same Claude Console organization can reach different parts of the Claude Compliance API purely because they were made at different times. Picture an older key created before the Safety Cases API was available, and its rotation replacement created while that API is available. Only the newer one holds the Safety Cases scopes. This timing rule applies to Console Admin API keys, which you can recognize by a secret that begins with `sk-ant-admin01-`.